**Q: I need a different tool list mid-conversation on a Claude message thread, and my model has preserved thinking. Fork and update the fork?**

Don't fork in that case. With the SDK helper for message threads (Claude API beta `message-threads-2026-08-12`, server-held conversations), `thread.fork()` makes a copy that keeps the thinking blocks from the conversation. When you change `system` or `tools` on a model with preserved thinking, those blocks need to be left out.

Use the params instead. `thread.params` (C# and Go `thread.Params`, Java `thread.params()`, PHP `$thread->params()`) holds the helper's fields and the full conversation. Remove the thinking blocks from its messages, set the new `tools` or `system`, and pass the result to the method that creates a helper. That starts a new thread.